**My guess is that professors were the fastest-growing group of Claude users at Syracuse, since they design the courses. Did faculty lead?**

No, students grew fastest. Syracuse University gave every student, faculty member and staff member a Claude license in October 2025. Anthropic's case study on the deployment reports that from October through April, student peak daily active users rose 394%, staff rose 214%, and faculty rose 146%. Faculty therefore had the smallest percentage increase of the three groups, although the case study says every category of user showed steady growth over that period. To bring faculty along, the university launched voluntary AI workshops that regularly draw 200 to 500 participants per session.